Replies from Claude reach an elevator-maintenance firm's C# CRM as free-form paragraphs, and the developer splits them on colons to fill a record. JSON outputs, part of structured outputs on Claude Platform, make the answer follow a schema, and the Claude C# SDK builds that schema from an ordinary type passed to the generic `Create<T>()` overload.

```csharp
using Anthropic;
using Anthropic.Models.Messages;
using Anthropic.Services;

var client = new AnthropicClient();

var response = await client.Messages.Create<ContactInfo>(new MessageCreateParams
{
    Model = Model.ClaudeOpus5_6,
    MaxTokens = 1024,
    Messages = [new UserMessageParam { Content = "Extract the key information from this email: ..." }],
});

public record ContactInfo
{
    public string Name { get; set; } = "";
    public string Email { get; set; } = "";
    public string PlanInterest { get; set; } = "";
    public bool DemoRequested { get; set; }
}
```

`ContactInfo` can be a plain class or a record. The SDK derives the JSON schema from it, transforms the schema, and parses each text block of the Claude Opus 5.6 response back into the type, which makes the colon-splitting code unnecessary.